**Choosing among global, multi-region and regional endpoints**

Three endpoint types (global, multi-region and regional) are open to a project that uses Claude through Google Cloud's Agent Platform, which is the offering named Claude Models on Google Cloud (Google managed). A project whose Claude API is operated by Anthropic sets its location to `global`; that setup is Claude Models on Google Cloud (Anthropic managed).